With no arguments supplied, a session in the Claude Cookbook's instant compaction demo (Python, Anthropic SDK) starts building its conversation summary at 7500 tokens, refreshes it after each further 2000 tokens, and compacts at 12000 tokens, using "You are a helpful assistant" as the system prompt. Those demo values are the defaults of four constructor parameters: `min_tokens_to_init`, `min_tokens_between_updates`, `context_limit` and `system_message`. All four belong to the `InstantCompactingChatSession` class, and spelling them out gives:

```python
session = InstantCompactingChatSession(
    system_message="You are a helpful assistant",
    context_limit=12000,
    min_tokens_to_init=7500,
    min_tokens_between_updates=2000,
)
```